For creating Facebook ads, managing them and reporting on them in Claude, the Claude marketplace offers a plugin from the developer Markifact. Someone browsing by category would find it under Marketing or under APIs, the two categories it is filed in. Its name is Facebook Ads by Markifact.